The ICE Data Services plugin for Claude lets users query bond trades that are reported to FINRA TRACE. According to its Claude marketplace listing, these queries cover both real-time and historical trades. Three product categories are named for the TRACE data: corporate, agency and securitized products. Municipal bond trades are also covered by the plugin, but those are the trades reported to MSRB RTRS.